**Q: Our plan was to paste a Claude Code config into the team wiki and have everybody copy it into their home directory. Is that how teams share settings?**

There's a more direct route. Save the shared settings as `.claude/settings.json` at the top of the repository and commit the file. Everyone who clones the repository then gets the same permissions, hooks, and plugin marketplace. The home directory file, `~/.claude/settings.json`, is for one developer's personal settings.

A few conditions apply to the committed file. Allow rules and `extraKnownMarketplaces` entries take effect only after each person trusts that folder itself, whereas deny and ask rules apply in every session. Claude Code also ignores the OpenTelemetry exporter variables in a repository's settings files, apart from some values that turn telemetry off.